**Got a rename cheat sheet for moving query strings from the legacy Usage and Cost API to the Analytics one?**

These are the renamed parameters in the beta Usage and Cost Analytics API:

| Legacy | Now |
| --- | --- |
| `bucket_width` | `time_bucket_width` |
| `context_window[]` | `context_windows[]` |
| `account_ids[]` | `actor_ids[]` |
| `service_account_ids[]` | `actor_ids[]` |
| `group_by[]=account_id` | `group_by[]=actor` or `actor_type` |
| `group_by[]=service_account_id` | `group_by[]=actor` or `actor_type` |

An actor is the identity behind a request. The tagged IDs you already pass work unchanged in `actor_ids[]`. On the response side, read `actor.user_id` or `actor.service_account_id`. The bucket parameter changed behavior along with its name: it no longer defaults to `1d`.